# Decision guide: planning for the two issuer kinds in Enterprise Managed Auth

Enterprise Managed Auth lets Claude sign an organization's users in to a connector by presenting an identity assertion, a signed JWT, to the connector's authorization server. It is available on Claude Team and Enterprise plans. Each customer workspace (the customer's tenant in your product) trusts one or more issuers, and every issuer belongs to one of two kinds.

| | Identity provider-issued | Claude-issued |
| - | - | - |
| Who issues and signs | The customer's identity provider | Claude |
| Issuer URL | The provider's own issuer URL | `https://identity.anthropic.com/issuers/<issuer-id>`, belonging to the customer's Claude organization |
| Detail to remember | Issued for a user who signed in to Claude through the organization's single sign-on (SSO) | `<issuer-id>` differs for each Claude organization and isn't the organization's ID |

**Does each kind need its own token endpoint logic?** The two kinds share one token format and one exchange at your token endpoint.

**Can you build a Claude issuer URL from an organization ID?** No, because `<issuer-id>` is a different value.

**Is an Okta-only design enough?** Identity provider-issued assertions work with Okta today, but if you accept them you should build for any identity provider. Let each workspace's administrators register their own issuer URL, place no restriction to Okta domains on it, and expect that an issuer URL can include a path.

**Must a workspace settle on a single issuer?** It can trust more than one, so plan for a list of issuers per workspace.